**MCP Registry API**

"MCP Registry API" is the term for any API that implements the OpenAPI spec defined by the MCP Registry, the Model Context Protocol (MCP) service that is currently in preview. The term describes conformance to that spec and is not tied to one host. The spec is kept in the `modelcontextprotocol/registry` repository on GitHub, at the path `docs/reference/api/openapi.yaml`.